# Entry ID, Group ID and Display Name in `anthropic_rate_limits`: A Comparison

The `anthropic_rate_limits` data source in the Anthropic Terraform provider (public beta) returns a list called `items`. Each item is a rate-limit entry with four read-only attributes: `id` for the entry's identifier, `group` for the rate-limit group that the limits apply to, `limits` for that group's limiter values, and `models` for the model names that are covered. Three values in this structure name something, and they differ in how far they can be relied on.

| Value | What it names | How stable it is |
|---|---|---|
| The item's `id` | The rate-limit entry | Stable within one organization, different between organizations |
| `group.id` | The rate-limit group | Identical in every organization and never changes |
| `display_name` | A model group, for human readers | May change |

The item's `id` is separate from the group's identifier and has a specific use. It is the value to pass as `rate_limit_id` when setting a workspace's overrides for that rate-limit group. Because it differs per organization, an entry `id` read in one organization will not match the corresponding entry in another.

The group's `id` is an opaque identifier; the documented example is `rlg_01VPTCmyiu5ZLsWkcxYG2pY8`. Two organizations that look at the same group see the same value.

Only `items.group.model_group` has a `display_name` alongside its `id`; the other group types carry an `id` alone. The name is a human-readable label such as `Claude Sonnet 4.x`, and it is intended for display only.